**New admin here. Who ends up seeing these Claude Tag identity tokens, and do they reveal anything about our Slack?**

Anthropic sends the token only to destinations you connect in **Federated agent access**, the feature that lets Claude prove its identity with a signed token instead of a stored credential. A destination can be a gateway you run, AWS, Google Cloud, or your authorization server.

The receiving system gets your organization ID and the agent ID. When the request comes from Slack, the token can also carry your Slack workspace ID in `slack_workspace_id` and the channel ID in `slack_channel_id` to that destination. It has no claim that names the person behind the request.